**So if I ask my assistant how to do something in KoalaFix, it can look the answer up in KoalaFix's own documentation?**

Correct. Of the ten tools in the KoalaFix connector, a shared memory for software teams listed in the Claude marketplace, two are devoted to help pages: `docs_search` searches them and `docs_read` reads them. Their purpose is to answer "how do I..." questions from KoalaFix's own docs. They are distinct from `recall`, which asks what your team already knows. A question about how to hand a task to a teammate in KoalaFix is the kind these two documentation tools are for.